**Decision guide: can I use Claude for Outlook, and what do I need to do?**

Anthropic's Claude changelog announced that the Claude for Outlook add-in had moved from public beta to general availability on all paid plans. Three questions settle what a given person needs.

**Question 1: Were you already using the add-in in beta?**
If so, no action is required. Installs, permissions and Microsoft admin consent work as they did in beta. If not, the way to start is to install the add-in from the Microsoft Marketplace, after checking the next two questions.

**Question 2: Where is your mailbox?**
It must be on Exchange Online, whichever Outlook client you use.

**Question 3: Which Outlook client do you use?**

| Client | Add-in works | Stated requirements |
|---|---|---|
| Outlook on the web | Yes | Exchange Online mailbox |
| New Outlook on Windows | Yes | Exchange Online mailbox and Microsoft 365 subscription |
| Classic Outlook on Windows | Yes | Exchange Online mailbox and Microsoft 365 subscription |
| Outlook on Mac | Yes | Exchange Online mailbox and Microsoft 365 subscription |

As an example, a new user on a paid Claude plan who runs classic Outlook on Windows needs a Microsoft 365 subscription and an Exchange Online mailbox, and then gets Claude for Outlook from the Microsoft Marketplace. A colleague who has used the add-in since the beta has nothing to do.